Claude Opus 5.6 and Claude Sonnet 5.6 can both be used on paid plans, in the Claude apps and in Claude Code. Claude Sonnet 5.6 has one additional route: it is offered in the Claude apps on the Free plan. Anthropic's changelog names only Sonnet 5.6 for the Free plan, and names only the Claude apps for that Free plan access.